The Operations plugin from Anthropic's repository anthropics/knowledge-work-plugins provides six slash commands. Its README defines these commands as explicit workflows, meaning that the user invokes them by typing the command. The six are `/vendor-review`, `/process-doc`, `/change-request`, `/capacity-plan`, `/status-report` and `/runbook`. They differ from the plugin's skills, which are domain knowledge that Claude uses automatically when it is relevant.